**Q: Claude Platform and Claude Enterprise expose the same data to compliance tools, correct?**

No, they differ on conversation content. Both account types can send Claude data to over 100 security and compliance tools through Claude Compliance API integrations, but Anthropic's Claude changelog states: "The Claude Platform makes only activity events available." Claude Enterprise can make both conversation content and activity events available to a tool, once the organization's Primary Owner has turned on the Claude Compliance API and the tool has been connected. A tool connected on the Claude Platform therefore gets access to activity events and no conversation content, while a tool connected on Claude Enterprise can get both.